A community theatre's box office manager, Devon, handles everything from setting up shows to sorting out orders and price reductions. Before adding another tool to Claude, he wants to know whether it touches only one corner of that job or most of it.

The Ticket Tailor plugin for Claude is aimed at event organisers like him. It gives them tools to interact with a Ticket Tailor box office account. According to its listing in the Claude marketplace, the plugin covers nearly every aspect of event ticketing, "from event creation and ticket issuing, to managing orders, discounts, products, and more."

That breadth is the listing's own claim, and the wording is "nearly every aspect" rather than every one. Devon can compare his weekly tasks with the tool names shown at claude.com/marketplace/plugins/ticket-tailor, then choose "Add to Claude" if they match.